**Two Claude Platform cost reports disagree: one has rows with `workspace_id` of `null`, the other has no such rows but shows a `wrkspc_` ID I don't recognize. Which is wrong?**

Probably neither, because two APIs label the default workspace differently. The legacy Usage and Cost API reports show `null` as the `workspace_id` of your organization's default workspace. The Usage and Cost Analytics API reports that workspace's usage and cost under its actual `wrkspc_` ID, since the default workspace has one like any other workspace.

Check whether the unfamiliar ID is your default workspace's ID. If so, the legacy report's `null` rows and the Analytics report's rows under that ID refer to the same workspace, and you can map one to the other when comparing.